Expecting a special request format, a developer at a piano-rental business started writing a wrapper so Claude could call the private tuning-schedule service. The wrapper isn't needed.

The service is a Model Context Protocol (MCP) server behind an MCP tunnel on Claude Platform (research preview). In the Messages API, it goes in the `mcp_servers` array like any remote MCP server. The request body and the `anthropic-beta` header use the standard format of the MCP connector, the feature that calls remote MCP servers, for example with the `mcp-client-2025-11-20` beta. The `url` is the only tunnel-specific value. With the Python SDK's `client.beta.messages.create`, the relevant arguments are:

```python
mcp_servers=[
    {
        "type": "url",
        "url": "https://tuning.YOUR_TUNNEL_DOMAIN_HERE/mcp",
        "name": "tuning",
    }
],
tools=[{"type": "mcp_toolset", "mcp_server_name": "tuning"}],
betas=["mcp-client-2025-11-20"],
```

The `mcp-tunnels-2026-06-22` beta is a separate one, used by the Tunnels API.